On Monday morning, an HR software vendor finds that its onboarding agent refuses to start new sessions. The server, which runs self-hosted Claude Managed Agents, halted the agent over the weekend after an automated review flagged it. The team wants it working again before new hires log in.

The halt came from **Auto-pause**, the setting that lets risk detection pause agents after reviewing their recent sessions. To lift it, an administrator goes to the onboarding agent's page in the console and clicks **Resume**. Resuming gives no lasting exemption: the next check can pause the same agent again. The team can look into the cause on the **Risk detection** page, where selecting the risk and then a session shows the finding, the evidence, and a recommended fix. Sandboxes that the pause ended stay gone after the agent resumes.